**New to this: which websites can a sandboxed command in Claude Code connect to out of the box?**

Claude Code's Bash sandboxing lets a sandboxed shell command connect to the hosts on your allowed list, and that list starts empty. "Host" here means a website or server named by its domain, such as `example.com`. An empty list doesn't mean every connection fails, though. When a command tries to reach a host that isn't on the list, your permission mode decides what happens, and there are three possible outcomes: Claude Code asks you, the command connects, or the connection is blocked. You can allow further hosts in your settings so that commands reach the servers they need.